**The Retriever class as coordinator**

`Retriever` is the coordinating Python class in the multi-index RAG (retrieval-augmented generation) pipeline from the Claude Academy course on Claude with Google Cloud's Vertex AI. It does three things with a user query: it forwards the query to each index, collects the results that come back, and merges them into a single ranked list. In the course, the indexes are `VectorIndex` for semantic search with embeddings and `BM25Index` for lexical search. The forwarding and collecting happen in one line of its `search()` method:

```python
all_results = [index.search(query_text, k) for index in self._indexes]
```